A developer of an interactive thriller-writing tool on Claude Platform encrypts her workspace with her own key. She knows that Anthropic may, in three narrow cases, keep specific records under Anthropic-managed encryption, and she wonders whether an automated system alone makes that call and which rules then govern the records.

For customers using customer-managed encryption keys (CMEK), preservation outside the key requires a human reviewer's explicit decision and follows Anthropic's retention policy for commercial data. That statement holds outside of CSAM screening, which is the exception.

The three cases are legal retention requirements, exigent risk of serious harm, and violations of Section D.4 of Anthropic's Commercial Terms of Service or equivalent terms in another applicable agreement. For every instance of preservation, a Compliance API Activity Feed event is generated with a reason code.